To ground a lesson in academic standards, Claude is instructed to query the Learning Commons Knowledge Graph before any drafting starts, whenever that standards connector is available in the conversation. The calls to make are laid out per subject in `references/learning-commons-kg.md`. Skipping them while connected counts as a critical failure. Claude takes from each result only what the call asks for, posts no recap of the findings to the teacher, and moves on to building the lesson. This procedure is Step 2, Ground in standards, of the `k12-lesson-plan-creation` skill from Anthropic.